**How to relay a Claude stream from a TypeScript server to a browser**

When a web page needs to show Claude's reply as it is generated, the Claude TypeScript SDK can carry the stream from server to browser, so there is no wire format to design.

**Step 1. Return the stream from the server.** Create it with `client.messages.stream` and convert it into a response body:

```typescript
const stream = client.messages.stream({
  model: "claude-opus-5-6",
  max_tokens: 64000,
  messages: [{ role: "user", content: "Write a story" }],
});
return new Response(stream.toReadableStream());
```

**Step 2. Rebuild it in the browser.** Import `MessageStream` from `@anthropic-ai/sdk/lib/MessageStream` and hand it the body of the response `res` from your server:

```typescript
import { MessageStream } from "@anthropic-ai/sdk/lib/MessageStream";

const stream = MessageStream.fromReadableStream(res.body!);
stream.on("text", (text) => console.log(text));
const finalMessage = await stream.finalMessage();
```

The browser side needs no API key. It gets `.on("text")` for the text as it arrives and `finalMessage()` for the complete message.

**Step 3. Read the usage if you need it.** On a stream from `client.messages.stream`, the message that `finalMessage()` resolves to includes token counts, such as `finalMessage.usage.output_tokens`.

**Step 4. Decide what users may see.** `toReadableStream()` does not filter. Every event is forwarded, and that includes the model's thinking and its tool calls. If those should stay hidden from users, have the server send only the text instead of relaying the whole stream.